**Q: Quick setup in corporate-legal. What does it actually cover?**

The quick path of the cold-start interview in Anthropic's corporate-legal plugin is described as taking 2 minutes. It records four things about you: your role, your practice setting, your jurisdiction and your module selection. Modules are the plugin's practice areas, namely M&A, board, public and entity management. For the rest it supplies working defaults, covering materiality thresholds, issues-memo format, board-minutes format and disclosure-schedule format. Those values are generic, so they let you start using the plugin's commands but do not reflect your own thresholds or house formats, which the longer full setup collects.